The `anthropic_beta_memory_store` data source of the Anthropic Terraform provider exposes seven read-only attributes for the memory store it retrieves: `id`, `name`, `description`, `metadata`, `created_at`, `updated_at` and `archived_at`. The `id` is the store's `memstore_...` ID. `created_at`, `updated_at` and `archived_at` are timestamps given as strings in RFC 3339 format, and `archived_at` is `null` when the store hasn't been archived.